A freelance developer wants to prototype a tool that turns a client's recorded workshops into text, but no budget has been approved yet. She needs to know whether she can get credentials for Deepgram's speech services without paying first.

According to the Deepgram README in the Claude Cookbooks (`third_party/Deepgram` in `anthropics/claude-cookbooks`), she can. Developers who are ready to begin get a free Deepgram API key and free credits from the Deepgram Console. The sign-up address is:

```
https://console.deepgram.com/signup
```

With that key and those credits, the README says, she can start building on Deepgram's speech, text and intelligence APIs. The reference for those APIs is at https://developers.deepgram.com/reference/, so her two steps are to sign up in the Deepgram Console and then consult that reference while she builds.